At the end of the quarter, Hannah, a freelance translator, is bringing her personal spreadsheet up to date. She needs to go back over her past buying and selling on Coinbase and look at her portfolios, and she asks whether Claude can reach those records.

The Coinbase connector for Claude includes tools for both jobs. A tool is a named function that the connector makes available in Claude. Three of them concern orders:

- `coinbase_orders_list`
- `coinbase_orders_get`
- `coinbase_orders_fills`

Two concern portfolios:

- `coinbase_portfolios_list`
- `coinbase_portfolios_get`

Orders and portfolios each have a list tool and a get tool, and orders have a third tool for fills. Once Hannah adds the connector from the Claude marketplace on claude.com, she can check past orders and portfolios in Claude. The connector is read-only, so the order tools cannot place a new trade; that requires the Coinbase app.